Refused messages shouldn't be replayed later as if they were a normal turn. When you send the `thread` field yourself on the Claude Messages API (message threads, beta `message-threads-2026-08-12`), keep such a turn out of your saved history, hand the reply to the caller, and forget the response id with `previous_id = None` in Python so the thread isn't continued. Next time, drop those messages or word them differently, while still supplying a `tool_result` for any `tool_use` left pending. The signal for all of this is `stop_reason == "refusal"` on the reply.